Some upstream systems only push events, by webhook, WebSocket or message bus, and offer no change feed that a cursor can address. An MCP server that wraps one has no meaningful check function to write. SEP-3415 (the MCP Events Extension, Final, created 2026-10-05) covers this case in its non-normative server SDK guidance: the author leaves the check function out, emits each incoming event, and lets the SDK's ring buffer serve poll. In the example Python SDK, such a type is marked `emit_only=True`.

```python
async def on_pagerduty_webhook(payload):
    server.emit(Event(name="incident.created", data={...}))

@server.event(name="incident.created", description="Fires when a new PagerDuty incident is created",
              emit_only=True, input_schema={ ... }, payload_schema={ ... })
class IncidentCreated:
    pass
```